Broad read access with a narrow write grant is one way to scope connectors in Claude Enterprise. Every group gets read-only drive and wiki connectors. Read-write on the ticket tracker goes to Engineering, since that team files tickets all day, and it comes with the risk owner's sign-off. A more tightly held group, payments-eng, remains read-only and receives no connector whose data lies beyond its remit. This is the setup chosen by Pluto, the example company in Claude Academy's rollout course.